`max_retries` set to `0` on a Claude SDK client makes each call send one request, which suits the client that performs Plugins API uploads. The name varies by language:

| Language | Setting |
| --- | --- |
| TypeScript, PHP | `maxRetries` |
| Java | `.maxRetries()` |
| C# | `MaxRetries` |
| Go | `option.WithMaxRetries()` |

The `ant` CLI has no option that turns retries off.